`RegisterKey` and `DisableKey` are the IAM actions for creating and deleting external keys on Claude Platform on AWS. `RegisterKey` authorizes `POST /v1/organizations/external_keys`, and `DisableKey` authorizes `DELETE /v1/organizations/external_keys/{id}`. The rest of the group uses ordinary verbs: `ListKeys` for `GET /v1/organizations/external_keys`, then `GetKey` for `GET` and `UpdateKey` for `POST` on `/v1/organizations/external_keys/{id}`. All five carry the `aws-external-anthropic` prefix and are Management (control-plane) events in CloudTrail.